# Worked example: Anthropic email updates across two Claude Enterprise organizations

A company runs two organizations on Enterprise plans, one for Research and one for Sales. Each has its own **Email updates from Anthropic** setting, which controls Anthropic's emails to members about new features, tips, and occasional offers.

Dana, an Owner in Research, goes to **Anthropic support and updates** (named **Anthropic updates** in some organizations), finds Email updates from Anthropic, turns the switch off, and selects "Turn off" in the dialog. Sales leaves its setting on. Once the change takes effect, the results are as follows.

- **Lee, a member of Sales only,** is unaffected. The setting applies to one organization, so a company that wants the same outcome everywhere has to change it in each organization.
- **Priya, a member of both organizations,** stops receiving the updates. If any organization that a person belongs to as a member has the setting off, the emails stop for that person.
- **Omar, whose custom role in Research includes Owner access,** stops receiving them too. Members with a custom role are affected even when the role includes Owner access.
- **Dana** sees no difference, because the setting doesn't affect updates sent to Owners and Primary Owners. Emails to Owners, Primary Owners, and admins about running the organization also continue.

Neither Priya nor Omar is told about the change, since members are not notified when the setting changes. The change covers email only. If Dana later reverses the decision, she turns the switch on and has nothing to confirm.